# What the Glob Tool Returns in Claude Code

Glob is the tool Claude invokes in Claude Code to find files that match a pattern. Its defaults are broad. Dotfiles (files whose names begin with a dot) appear in the results, and so do files that `.gitignore` excludes. Three environment variables narrow the results or change how long a search may run.

`CLAUDE_CODE_GLOB_HIDDEN` controls dotfiles. Setting it to `false` removes them from Glob results. The change applies to Glob alone: `@` file autocomplete, `ls`, Grep and Read behave as before.

`CLAUDE_CODE_GLOB_NO_IGNORE` controls gitignored files. The name is a negative, so the value needs care: `false` is what makes Glob respect `.gitignore` patterns. With the variable unset, Glob returns every matching file, ignored or not. The `@` file autocomplete is governed separately by its own `respectGitignore` setting.

`CLAUDE_CODE_GLOB_TIMEOUT_SECONDS` reaches further than its name suggests, because it sets the timeout for both Glob and Grep searches. The unit is seconds. The default is 20 seconds on most platforms and 60 seconds on WSL.

All three can go under the `env` key of `~/.claude/settings.json`, where they apply every time `claude` runs:

```json
{
  "env": {
    "CLAUDE_CODE_GLOB_HIDDEN": "false",
    "CLAUDE_CODE_GLOB_NO_IGNORE": "false",
    "CLAUDE_CODE_GLOB_TIMEOUT_SECONDS": "90"
  }
}
```

With this file, Glob leaves out dotfiles and gitignored files, and Glob and Grep searches each get 90 seconds. Only the timeout line has any effect on Grep.